**Which variables point Claude Code at Agent Platform in a GitLab pipeline**

For a GitLab CI/CD job (beta integration) in which Claude Code uses Google Cloud's Agent Platform, the example configuration declares a project, a region and a provider flag at job level. The project ID stored in `GCP_PROJECT_ID` is passed on as `ANTHROPIC_VERTEX_PROJECT_ID`, the region `us-east5` is assigned to `CLOUD_ML_REGION`, and the flag `CLAUDE_CODE_USE_VERTEX` is given the value `"1"`. The example job that carries these settings is named `claude-vertex`; only its variables are shown here.

```yaml
claude-vertex:
  variables:
    CLOUD_ML_REGION: "us-east5"
    CLAUDE_CODE_USE_VERTEX: "1"
    ANTHROPIC_VERTEX_PROJECT_ID: "$GCP_PROJECT_ID"
```